An IT administrator receives a ticket from a developer: "My alert bridge won't load, and Claude Code says 'blocked by org policy'." The developer has already spent an hour rereading his code, but the fix isn't in the code. His bridge is a channel, an MCP server that pushes events such as webhooks or chat messages into a Claude Code session. That message means the organization admin needs to enable channels first.

Channels are in research preview, and Team and Enterprise organizations must explicitly enable them. The developer can't get around this with `--dangerously-load-development-channels`, since that flag skips only the approved allowlist and the `channelsEnabled` organization policy still applies. Once the administrator has enabled channels, the developer can start his session again:

```bash
claude --dangerously-load-development-channels server:webhook
```